**Q: A colleague says passing batch as a categorical covariate in scVI corrects more gently than `batch_key`. True?**

According to the scvi-tools troubleshooting guide in Anthropic's Bio-Research plugin (anthropics/knowledge-work-plugins), yes. The guide describes `categorical_covariate_keys=["batch"]` as "Less aggressive than batch_key". It suggests this setting as one way to counter over-correction, the situation where integration removes too much variation and biological signal is lost. The option goes into `setup_anndata` in place of `batch_key`, alongside the counts layer:

```python
scvi.model.SCVI.setup_anndata(
    adata,
    layer="counts",
    categorical_covariate_keys=["batch"]  # Less aggressive than batch_key
)
```